Something looks broken to the developer of a beekeeping advice app: the Claude Console shows the company's Amazon S3 bucket in a healthy state, yet the bucket holds nothing new. She is about to tear down the setup and start over.

She can leave it alone. While a change to customer-owned storage in Enterprise Frontier Safeguards (EFS, in beta) is pending, the bucket can read **Active** in **Storage destinations** with no new objects under `slab/` or `safeguards-data/slab/`, even when setup succeeded. In that period the workspace's Sealed Safety Data might go to Anthropic-managed storage, so only test requests with no sensitive data should be sent. One exception applies on Claude Platform: for an existing workspace on Legacy Zero Data Retention (ZDR) getting its first bucket, Anthropic retains no more data than on Legacy ZDR until the change takes effect. After 4 hours without objects, contact your Anthropic account team.